**An allowlist that admits every Anthropic customer**

An endpoint that trusts any request from Anthropic's network, and checks nothing else, has no way to separate your organization's traffic from that of another Anthropic customer. The reason is that `160.79.104.0/21` and `153.61.208.0/20`, Anthropic's outbound IP ranges, are common to all of its customers. An IP match confirms the route through Anthropic and leaves the sender unknown. Pair any allowlist for these ranges with another form of access control.